**Running scripts before, after, and at the end of a helper's work**

A researcher named Arjun has a Claude Code helper that refactors analysis code. He wants one script to inspect commands beforehand, another to run after files change, and a third when the helper is done. Today he launches all three by hand.

Hooks in the subagent's frontmatter, defined in its markdown file, cover these moments. The most common events for Claude Code subagents are:

| Event | Matcher input | When it fires |
| :- | :- | :- |
| `PreToolUse` | Tool name | Before the subagent uses a tool |
| `PostToolUse` | Tool name | After the subagent uses a tool |
| `Stop` | (none) | When the subagent finishes |

Arjun matches the first two on tool names such as `Bash` or `Edit|Write`. `Stop` takes no matcher input and is converted to `SubagentStop` at runtime. For a project-level subagent, the folder containing the agent file must be trusted first.